A backend contractor exported `ANTHROPIC_API_KEY` in her shell, launched VS Code from the dock, and was surprised when the Claude Code VS Code extension still asked her to sign in.

She has two ways forward. One is to sign in with her Claude account when the chat panel asks.

To use the API key instead, she follows three steps:

1. Install the standalone Claude Code CLI, the command-line version of Claude Code.
2. Run `claude` in the shell where the variable is set, and approve the key.
3. Quit VS Code, then start it from that same shell so that it inherits the variable.

```
claude
code .
```

The first command is where she approves `ANTHROPIC_API_KEY`. The second, run after quitting VS Code, opens the editor with the variable inherited from the shell.